Mei started a bug fix in her browser at claude.ai/code during a train ride. Back at her desk she wants to carry on in her terminal, so she runs `claude --resume`, and the conversation isn't in the list.

`--resume` is the wrong tool here. It reopens conversations stored in this machine's local history and doesn't show cloud sessions, the Claude Code sessions that run on cloud infrastructure. The flag that pulls a cloud session into the terminal is `--teleport`:

```bash
claude --teleport
claude --teleport <session-id>
```

With no argument, Claude Code opens an interactive picker so Mei can choose a session. With an ID, it resumes that specific session directly. She runs it from a checkout of the session's repository, signed in to the claude.ai account that the cloud session used.